**Network policies that grant cluster DNS to all pods**

An all-pods DNS policy in Kubernetes covers self-hosted Claude Managed Agents sandboxes too, and it lets their code send data out inside lookups. When `egress.mode` is `closed` or `gateway`, exclude pods labeled `anthropic.com/role: sandbox` from every policy of this kind. Don't count on the sandboxes' startup checks, which block a pod that reaches a forbidden address, because they can miss this access. Run the DNS checks from your release archive's documentation at installation and after each policy change.